**Create request versus continue request for async tool results**

The create request, which opens a Claude Messages API message thread with `"thread": {"type": "create"}` and the full conversation, is the permissive one: any async tool result that a request without `thread` accepts, it accepts too. The continue request, which sends only new messages plus `previous_message_id`, gives no such guarantee. Sending a result through it can return a 404 with code `thread_not_found`. Both request types need the beta header `message-threads-2026-08-12`.